Conference and event deposits, maintenance contracts paid ahead, software licenses and subscriptions, insurance premiums (typically for 12-month policies) and prepaid rent where lease terms apply are all common prepaid items. Each is amortized over the period in which it provides benefit. The usual entry credits prepaid expense and debits the matching expense account, such as insurance, software or rent. Anthropic's finance plugin describes this treatment under prepaid expense amortization in its `journal-entry-prep` skill.